The GIS Cloud MCP server, through which Claude acts on a GIS Cloud account, follows what its Claude marketplace listing calls a propose-confirm model. Under that model the user approves every write, and destructive actions are clearly flagged. Access to the account is granted through OAuth and is account-scoped. These descriptions of approval, flagging and access come from GIS Cloud's own listing.